**Is a Safety Case file's `updated_at` interchangeable with the API's?**

*I'd like to compare them to decide which copy is fresher. I assumed they move together.*

They follow different rules. In Claude Platform's Safety Cases API (beta, part of the Compliance API), `updated_at` also changes when a Safety Notice, a message from Anthropic, names the Safety Case. In a Safety Case file, which Anthropic can write to a bucket in your own cloud account, `updated_at` changes only when Anthropic writes the file.

Precision differs too. API times have fractions of a second, such as `2026-11-23T18:42:07.106255Z`, while file times are in whole seconds. The file's `created_at` can also be slightly earlier than the API's, so an exact comparison of timestamps can fail.